**When a Claude API file deletion fails**

A failed attempt to delete a file through the Claude API may be one of the general HTTP errors that any method can return, or it may carry a specific code. The status alone does not separate the specific codes, since all four share HTTP 400. They are `organization_on_hold`, `cmek_key_network_blocked`, `cmek_key_disabled` and `claude_code_key_creator_not_member`. This set of four is the one listed for the Delete File endpoint, `DELETE /v1/files/{file_id}`, in the beta API reference.